To compare spending on two prompts, the developer of a podcast show-notes tool measures the length of each request and reply string, converts it to tokens with a rule of thumb, and concludes that prompt B is cheaper. That conclusion is unsafe. String-length estimates are off by enough to reverse a cost comparison, so prompt A could really be the cheaper one.

No guessing is needed, because the Claude API response carries a `usage` block with the token counts. The eval runner, the script that sends each test case and stores its result, should read that block and save four figures on every row: input tokens, output tokens, cache-read tokens and cache-write tokens. The cost comparison between the two prompts is then computed from those recorded figures.